An automation that Yusuf maintains for a publishing house began hitting 404 for one Slack workspace. A colleague had removed the workspace from Claude Tag the week before and then set it up again.

The stored identifier is the cause. A Claude Tag workspace's `id` starts with `slws_` and stays fixed while the workspace remains set up, as does `created_at`, the time it was set up by whichever route. Removal followed by a fresh setup produces a new `id`, and the old one keeps returning 404. Yusuf finds the replacement through the Claude API's beta List Slack Workspaces endpoint, using Slack's identifier:

```bash
curl "https://api.anthropic.com/v1/organizations/claude_tag/slack_workspaces?slack_workspace_id=T0123ABCD" \
    -H 'anthropic-version: 2026-10-21' \
    -H 'anthropic-beta: experimental-claude-tag-2026-10-21' \
    -H "Authorization: Bearer $ANTHROPIC_API_KEY"
```

The workspace in `data` carries the new `id`.